**A reviewer flagged my "useless" thinking block. Are they right?** *My teammate says that a block with `"thinking": ""` carries nothing and wants it filtered out of our Claude Messages API tool history.*

Leave it in. During tool use the `thinking` block is required even when its text is an empty string, and it isn't bare anyway: it has a `signature` field. Here is the block as `claude-opus-5-6` returned it ahead of a `get_weather` call in Anthropic's example:

```json
{ "type": "thinking", "thinking": "", "signature": "EosnCkYICxIMMb3L" }
```

When you build the request that returns the tool's result, this block goes back inside the `assistant` message, next to the `tool_use` block it arrived with. A filter that tests for empty text would remove something the tool loop needs.